**Q: Beginner question: can the Go library tell me about skill and artifact activity across my organization? I don't know what these calls are named.**

Yes. Look under `client.Beta.Organization.Analytics`, the beta organization analytics group of the Anthropic Go SDK, where `Skills` and `Artifacts` each have a `List` method.

For skills, `client.Beta.Organization.Analytics.Skills.List(ctx, query)` takes an `anthropic.BetaOrganizationAnalyticsSkillListParams` query, sends GET /v1/organizations/analytics/skills, and returns pages of `anthropic.BetaAnalyticsSkillActivity`.

For artifacts, `client.Beta.Organization.Analytics.Artifacts.List(ctx, query)` takes an `anthropic.BetaOrganizationAnalyticsArtifactListParams` query, sends GET /v1/organizations/analytics/artifacts, and returns pages of `anthropic.BetaAnalyticsArtifactActivity`.

In both calls, `ctx` is a `context.Context`, the page is a `*pagination.PageCursor` of the item type, and an error is the second return value.